During setup, an IT administrator suggests saving the plant's configuration in the same synced folder where the nightly CSV exports land, since everyone can reach it. The config-profile contract in Claude for Manufacturing rules that out. The `## Plant context` block is written to the file at `profile_path`, and never to the export folder, a shared or synced folder, or a file that a repository commits. After writing, the skill states the path it wrote to, so the administrator knows where the profile ended up.

Plants that were configured earlier may have an older profile in `CLAUDE.local.md` or in the project's memory. A reconfigure reads the profile from that older location and writes the new files.